**Q: I keep hearing "fix the root cause, don't reword" for eval hill-climbing on Claude apps. So every round needs a big rewrite?**

No. The measure is effect, not diff length. The aim is a change large enough in its result for the eval to see above its noise floor, the score variation between runs of unchanged code, and a very short diff can achieve that. Supplying one missing fact can be the whole fix. So can adding a new tool or choosing a different `effort` setting. A section rewrite is right when that section causes the failing behavior. When the cause is a single gap, filling the gap is a complete round, however few lines it takes.